**`ccr_agent_proxy_credential_updated` as the record of an API secret swap**

`ccr_agent_proxy_credential_updated` is the Activity Feed event written when a request to the Claude Tag API replaces the secret of a Bundle credential. The credential's `id` stays the same after that request. A different event, `ccr_agent_proxy_credential_rotated`, is recorded when a person enters the new secret in claude.ai, and in that case the credential is given a new `id`. Most Claude Tag changes record identical events from either place, and replacing a secret is one of the exceptions. The Claude Tag API is in beta and available only to Claude Enterprise organizations.